Hana teaches a university chemistry practicum and is writing a handout for students who will analyze spectra with Claude. Her draft tells them to open every chat with a paragraph explaining how often Claude should check in with them.

Claude Science, which brings science plugins and interactive viewers to Claude, has a control for this purpose. A permission setting, found in the message box, determines how independently Claude works. It offers two choices, **Auto** and **Manual**. On Auto, Claude carries on without pausing to ask about each step, and automated safety checks run ahead of most actions. On Manual, Claude asks first when it wants to use new tools or open new sites. Hana's handout can point students to the message box and name the option she wants them to pick.